Dana runs operations for a small marketing agency. Her agents need logins to do their work, and so far she has kept those logins in a shared spreadsheet and copied them around by hand. She asks whether Claude Managed Agents has a proper home for them.

It does: a vault. In Claude Managed Agents, a vault stores credentials for use by agents during sessions, which is the job that her spreadsheet has been doing. The Claude API represents a vault as a `BetaManagedAgentsVault` object, and the vault endpoint described here is in beta.

Once a vault exists, Dana's developer can look it up with `GET /v1/vaults/{vault_id}`, sending `anthropic-beta: managed-agents-2026-04-01` as Anthropic's example request does. The call returns that `BetaManagedAgentsVault` object.